**Q: Why would a big Claude batch with lots of web searches take so long to finish? I assumed batch jobs could search without any limit.**

That assumption is mistaken. The Message Batches API throttles web search requests, and it does so for each organization. The purpose is to protect capacity that is shared.

As a result, a large batch in which Claude performs many searches might need more time to complete. The throttle is applied at the organization level, so the number to check is your organization's web search rate limit, shown on the Rate limits page in the Claude Console. Allow extra completion time when you schedule a search-heavy batch, or contact sales from that page to ask for a higher limit.